**First deprecated, first retired?**

*Sorting a migration backlog by deprecation date. Safe to assume Claude models retire in that same order?*

No, and 2025 has a counterexample. Deprecated means still functional but no longer recommended, while retired means that requests fail. Claude Opus 3 (`claude-3-opus-20240229`) was deprecated on June 30, 2025 and wasn't retired until January 5, 2026. The two Claude Sonnet 3.5 versions, `claude-3-5-sonnet-20240620` and `claude-3-5-sonnet-20241022`, were deprecated afterward, on August 13, 2025, yet their retirement came first, on October 28, 2025. A backlog ordered by deprecation date would have put Claude Opus 3 on top even though Claude Sonnet 3.5 stopped working more than two months sooner. Sort by retirement date instead. These dates are for Anthropic-operated platforms, including the Claude API.